**Our nightly job calls the Claude API with a key that one engineer made for herself. It works fine, so is there any reason to change it?**

Yes. A personal API key is the right choice for a tool that only its owner runs, and it stops working once that person leaves the organization or is removed. Your nightly job would lose access along with her.

When a shared or unattended workload has to use a key, give it a service account key, which keeps working after any one person departs. An organization admin creates it in the Claude Console by setting **Linked account** to a service account. Your engineer can keep a personal key for the tools she alone runs.